**Q: I'm building a small app on the Messages API, and Claude has no idea about things that happened recently. Do I have to paste in fresh information myself every time?**

No. Give Claude the web search tool. Without it, Claude answers from what it learned in training, so it lacks anything newer than that training and anything that was never part of it. When a question depends on such facts, somebody has to look them up, and that job lands on you.

Once the web search tool is in your Messages API request, Claude does the lookup itself. It searches the web while working on your request and builds its answer from what it finds. Each search is billed on top of tokens, and not every cloud platform offers the tool.